**Per-user activity from the Claude Analytics API: which path?**

Use List User Activity, which is a GET request to the `users` path among the Claude API's organization Analytics endpoints:

```
GET /v1/organizations/analytics/users
```

The endpoint returns per-user activity for a given day, so it answers the question of what individual users did on that date. Results come back with cursor-based pagination, meaning that they are split into pages and a cursor is used to move from one page to the next. For organization-wide summaries across a date range, the endpoint to call is GET `/v1/organizations/analytics/summaries`.